Overriding a client's Claude API key with a token now takes one step, with no code to clear the key. Go SDK v2 swaps the credential for a single request when you pass `option.WithAuthToken` on it, without an accompanying `option.WithHeaderDel("X-Api-Key")`:

```go
client.Messages.New(ctx, params, option.WithAuthToken(token))
```

C# SDK v13 does the replacement through a `WithOptions` modifier, where `AuthToken = token` stands alone without `ApiKey = null`, whichever kind of credential the client held. This does not work on the C# cloud platform clients, which ignore an `ApiKey` or `AuthToken` set that way.